**What's the base URL for Zoom's REST API?**

It is `https://api.zoom.us/v2`, according to the `build-zoom-rest-api-app` skill, a reference file in the partner-built Zoom plugin for Claude (GitHub repository anthropics/knowledge-work-plugins). That address is also the global default: Zoom has regional base URLs too, but the global entry in the skill's region table is this same URL.

Endpoint paths are appended to it. The skill's example for listing active users, 300 per page, looks like this:

```bash
curl "https://api.zoom.us/v2/users?page_size=300&status=active" \
  -H "Authorization: Bearer ACCESS_TOKEN"
```

Here `ACCESS_TOKEN` is a placeholder for the OAuth access token that your app has obtained.